**Q: `session.status_idle` means my Claude managed agent finished the job, right? I've been marking tasks complete as soon as I see it.**

Not necessarily. In a managed agent's event stream on Claude Platform, `session.status_idle` means only that the agent has stopped and is waiting for input. Check `event.stop_reason.type` before treating the work as done:

- `end_turn`: the agent finished its turn, or you interrupted it.
- `requires_action`: a tool call needs an answer from you.

Inside your Python SDK `for event in stream:` loop over the session's event stream, the check looks like this:

```python
if event.type == "session.status_idle":
    if event.stop_reason.type == "end_turn":
        print("Turn finished or interrupted")
    elif event.stop_reason.type == "requires_action":
        print("A tool call needs an answer")
```